Anthropic's Enterprise AI Transformation Guide for Retail argues that the fastest return on investment (ROI) in retail often comes from operational workflows, even though consumer-facing AI experiences capture the headlines. It names four such workflows: demand forecasting, vendor management, compliance documentation and inventory optimization. The guide calls these back-office use cases "unglamorous" and says they deliver measurable savings without customer-facing risk. In its view, they also build organizational capability and executive support before a retailer expands to higher-visibility applications.